Lena is building an internal dashboard that shows which connectors employees cannot ask for, and she needs to tell her administrator what kind of key to issue.

The dashboard will call the Claude API's Get Connector Request Block endpoint, which retrieves the block that stops members from asking for one directory connector. It accepts these credentials:

- an Admin API key with the `read:connectors` scope
- an Admin API key with the `read:org_audit` scope
- a Compliance Access Key with the `read:compliance_org_data` scope, accepted only while the Compliance API is enabled

Whichever key she receives, each request also needs `anthropic-beta: ce-connectors-2026-09-16`. The Connectors API is in beta and open to Claude Enterprise organizations only; Claude Platform (Claude Console) organizations and organizations with HIPAA readiness enabled do not have it.